**How a streamed Claude response signals that it is finished**

A streamed reply from the Claude API winds down in three steps. First, the block of content being generated is reported as done, and that event is ContentBlockStop. Next, the message as a whole is reported as complete, which is the job of MessageDelta. Last comes a marker for the end of all information about that message, named MessageStop. Code that parses raw streaming events can use these three to tell the end of a block from the end of a message.